A friend at another company told the developer of an aquarium-maintenance advisor that only the encrypted data has to go into your own bucket, and the readable copies can stay elsewhere. His advisor, however, runs on Claude Models on Google Cloud (Anthropic managed), while the friend's app runs on Claude Platform.

The difference matters for Enterprise Frontier Safeguards (EFS), which is in beta. On Claude Platform, a customer-owned bucket is required for Sealed Safety Data (encrypted prompts, responses, and model reasoning) and optional for Transcripts and Safety Cases. Claude Models on Google Cloud (Anthropic managed) is stricter: the bucket in the customer's own cloud account is mandatory for Sealed Safety Data, for Transcripts (readable copies of a prompt and response), and for Safety Cases, which his team reviews.

He should plan his bucket to receive all three.